**I'm looking at the Metricool Social Media Management plugin in the Claude marketplace. Do I need my own Metricool login for it, or does it come with its own account?**

You use your own Metricool sign-in. The plugin's guided skills, which schedule a first post, read the last 30 days of your social accounts and find the best posting times per network, work through two things: the Metricool connector and your Metricool sign-in. When Claude runs one of these skills, it reaches Metricool by way of that connector, signed in as you. The plugin itself is made by Metricool Software S.L.